**Recognizing a browser tool call in the Claude Messages API**

A call to `left_click`, `left_click_drag`, `left_mouse_down`, `left_mouse_up` or `list_tabs` in the Claude Messages API can be identified by `type: "tool_use"` together with `toolset_name: "browser"`. The `name` field holds the tool's name and tells the five apart. Each call also carries the tool's `input`, a `caller` recording who invoked it, and an `id` string limited by the pattern `^[a-zA-Z0-9_-]+$`. These objects are tool use blocks, and the one for `left_click` is `BrowserLeftClickToolUseBlock`:

```
type: "tool_use"
id: string
caller: ToolUseCaller
input: BrowserLeftClickInput
name: "left_click"
toolset_name: "browser"
```